**When is a Managed Agents session budget worth setting?**

*Our Claude Managed Agents mostly behave, but some kick off overnight and nobody looks until morning. Which runs should I bother capping?*

Those overnight runs are the ones to cap. Set a session budget, an enforced limit on a single session's list cost, whenever a session runs without a human watching. Typical cases are cron-driven deployments, webhook-triggered agents, and long multiagent jobs where the coordinator's fan-out is data-dependent, meaning the input determines how much work gets spread across agents.

An unattended agent has no natural stopping point on cost, and a coding loop can retry a flaky test until morning. With a budget, the session goes idle with `budget_reached` and keeps its files, tool state, and conversation. Set the budget at session creation, since it can't be added later. The feature uses the `managed-agents-2026-04-01` beta header.